In the Anthropic TypeScript SDK, `_request_id`, the property set from the `request-id` response header, exists only on the top-level object that a method returns. Nested objects lack it, and so do messages built from a stream. For a stream created with `client.messages.stream()`, the ID is found on the stream object as `stream.request_id`. Read it inside a `text` event handler, or once `await stream.finalMessage()` has completed.